**Spot the error: four secret manager mistakes, with fixes**

Each exercise shows a piece of setup for a self-hosted Claude Managed Agents server whose `secret_store` section sends vault credential secrets to a secret manager. Find the fault before reading the fix.

**1. Google Cloud**

```yaml
secret_store:
  type: gcp_secret_manager
  project: 123456789012
  prefix: cma-server-prod--
```

*Fix:* The value shown is a project number. `project` takes the project ID, such as `my-project`. The server authenticates to Google Cloud in the same way as for inference, and the commands that grant it access are in the comments of `iam/gcp-secret-manager-role.yaml` in the archive.

**2. Azure**

```yaml
secret_store:
  type: azure_key_vault
  address: https://my-vault.vault.azure.net
  prefix: cma-server-prod--
```

*Fix:* `address` belongs to `hashicorp_vault`. Every block has `type` and `prefix`, but the location setting differs: `vault_url` for Azure Key Vault, `region` for `aws_secrets_manager`, and `project` for `gcp_secret_manager`.

**3. HashiCorp Vault on your own Kubernetes install**

The block uses `kubernetes: { role: cma-server }`, and the Vault Kubernetes role is bound to the namespace `cma`.

*Fix:* Sandboxes live in `cma`. The server logs in with its own pod's service account token, so the role must be bound to the server's namespace and service account.

**4. Docker Compose on an Arm machine**

```bash
docker compose exec cma-server /opt/cma-server/bin/linux_amd64/cma-server validate-store -config /etc/cma-server/config.yaml
```

*Fix:* Running the secret store check inside the server's container is correct, but the binary path names the wrong architecture. On Arm the command is:

```bash
docker compose exec cma-server /opt/cma-server/bin/linux_arm64/cma-server validate-store -config /etc/cma-server/config.yaml
```